**Q: In-house counsel here. What escalation details should I have ready for the privacy-legal setup interview?**

Expect to be asked for the full escalation matrix. When a user selects in-house as the practice setting, the `cold-start-interview` skill of the privacy-legal plugin, part of Anthropic's claude-for-legal repository, tells Claude to ask about four things: who the GC/CLO (general counsel or chief legal officer) is, the DPO (data protection officer) reporting line, when to loop in Security for a breach, and when something goes to the business. If your escalation matrix is already written down, the skill has Claude prompt for a link or a paste before asking you to type it from memory.